**Attesting to a control that already meets its recommendation**

Single sign-on is On, the recommended value is On, and a person attests to this automatic control anyway. What the Claude Compliance API Security posture response reports depends on the value chosen. Marking it Completed, or accepting a risk on that passing value, alters nothing visible: the rating remains `passed`, the status is the check's own `passed`, `matches_profile` or `exceeds_baseline`, and no attestation object is returned. A negative verdict in effect is different. It moves both status and rating to `failed` while `attestation` remains `null`. That verdict is the value Failed, `control_failed`.